Luis, a site reliability engineer, has an old Slack thread full of useful incident discussion, but Claude now fails there on every retry while new threads work. He is about to copy the history by hand into a new conversation.

Claude Tag has a command for this. A thread keeps the skills, plugins, and custom instructions it started with, so an old one can drift from the current setup. Luis sends this in the thread:

```
@Claude !restart
```

The command archives the stuck session and starts a fresh one with his organization's current configuration. The fresh session still reads the thread, so nothing needs copying. A second route also works: start a new thread, restate the request, and paste a link to the old thread so that Claude picks up the context.